"Probably Related" is a category in the five-level example relatedness scale of the NIH/FDA protocol template, an asset of the clinical-trial-protocol skill in Anthropic's anthropics/healthcare repository. It covers adverse events where evidence suggests a causal relationship and the influence of other factors is unlikely. The event occurs within a reasonable time after administration of the study intervention, is unlikely to be attributed to concurrent disease or other drugs or chemicals, and follows a clinically reasonable response on withdrawal (dechallenge). Rechallenge information is not required to fulfill this definition.